The backend of a language-exchange practice app sends each conversation back in full, including the reasoning from previous replies. Its developer assumed that every piece of old reasoning in the request would be charged, and her estimate multiplied all of it by the input price for each model she was comparing.

That assumption can overstate the cost. With thinking on the Claude API, Claude's reasoning comes in thinking blocks, and an earlier block is billed as input only if it stays in the context. When the API strips or drops a block, that block isn't billed. Which earlier blocks are kept varies by model, so a single formula doesn't cover all of her candidates. For each one, she needs to check which blocks that model keeps and count only those, at the length of the full thinking and not of its summary.